Priya is building an internal page for her marketing team. The first version shows only her own webinars, but her manager wants it to show webinars hosted by everyone. She wonders whether the wider view needs a different set of Zoom API calls.

The classic OAuth scopes reference in the oauth skill of the partner-built Zoom plugin, in Anthropic's knowledge-work-plugins repository, settles it. A scope is a named permission that an app is granted, and two of them apply here. `webinar:read` is described as "View your webinars", and `webinar:read:admin` is described as "View all user Webinars". Both list the same 19 associated APIs, among them List webinars and Get a webinar.

Her calls can therefore stay the same. What changes is the scope: `webinar:read` matches her personal version, and `webinar:read:admin` matches the one her manager asked for.